Values and image names differ in the alpha builds of the Claude Enterprise MCP tunnel chart. That difference is why an administrator should pause on finding an install whose chart version is a `3.0.0-alpha` release. No token should be created and no upgrade attempted until the steps are in hand, and those steps come from the organization's Anthropic account team.